Deciding which members are asked, at what time, in which place and with which questions is up to the admins of a Claude Enterprise organization. They can edit the questions or drop ones they do not want, select the recipients, set when a survey runs and pick where it shows up. These controls are part of in-app surveys, the Claude Enterprise feature for asking a team how Claude is helping.